**Our laptops have an MDM profile plus a managed-settings.json holding `forceLoginMethod`. We enabled merge, so shouldn't Claude Code pick the key up from the file?**

Merge doesn't help here. When Claude Code would select the MDM policy over the managed settings file, it ignores login keys in the file, and that stays true with this setting:

```json
{
  "managedSourcesBehavior": "merge"
}
```

`"merge"` (Claude Code v2.1.242 or later) normally applies every admin source that delivers a policy key, but login keys are handled separately. On any machine with both an MDM policy and a managed settings file, move them into the MDM policy. The login keys are `forceLoginOrgUUID`, `forceLoginMethod`, the gateway login keys and `allowedAdminConsoleOrgUUIDs`.